An engineer working on a language school's student portal already has each signed-in student's first name and email address. He wants to hand those details to the Zoom Virtual Agent chat and needs to know where they go.

The "Runtime User Context Refresh" example in the partner-built Zoom plugin (GitHub repository anthropics/knowledge-work-plugins) places settings and user details together on one global object, `window.zoomCampaignSdkConfig`:

```javascript
window.zoomCampaignSdkConfig = {
  env: 'us01',
  apikey: 'YOUR_API_KEY',
  firstName: 'Ada',
  email: 'ada@example.com'
};
```

The object has four fields. `env` is set to `'us01'`, `apikey` holds the API key, and `firstName` and `email` describe the user. "Ada" and ada@example.com are sample data, and `YOUR_API_KEY` is a placeholder, so the engineer fills in the student's own values and his real key. Field names must match the spelling shown: `apikey` is all lowercase, while `firstName` has a capital N.